**`Anthropic\Client` credential arguments in the PHP SDK**

`Anthropic\Client`, the Claude API client in the PHP SDK, accepts its credential through one of three named arguments: `apiKey`, `authToken`, or `credentials`. In the release for API version `2026-10-21`, at most one of them may be passed, and a second one makes the constructor throw `\InvalidArgumentException`. Earlier versions accepted a key and a token together and sent each in its own header, the key as `X-Api-Key` and the token as `Authorization`.

```php
// Throws "Pass at most one of `apiKey`, `authToken`, or `credentials`. Received `apiKey`, `authToken`."
$client = new Client(apiKey: $key, authToken: $token);
```